**Three groups of users of the Carta integration for Claude, compared**

The Carta integration for Claude serves three groups, and Carta's listing on the Claude marketplace describes different data and tasks for each one.

| Group | What the group can reach | Tasks described |
|---|---|---|
| Cap table customers | Cap table ownership, 409A valuations, stakeholder details | Pull that data, model pro-forma rounds, analyze exit scenarios |
| Investors | Investment metrics, fund performance, accounting data, company financials | Access that data |
| Carta Law clients | Live matter data, information extracted from executed documents | Ask about their legal work and get answers |

Cap table customers work with ownership records. A cap table (capitalization table) shows who owns a company's equity, and a 409A valuation is an appraisal of a private company's common stock. Beyond retrieving these along with stakeholder details, this group can look forward: a pro-forma round is a modeled, hypothetical financing round, and an exit scenario is a modeled outcome such as a sale of the company.

For investors, the emphasis falls on numbers about funds and companies. The four categories named are investment metrics, fund performance, accounting data and company financials, and the listing says investors can access them "instantly."

Clients of Carta Law ask Claude about their legal work. Their answers come from two places. One is live matter data, where a matter is an individual piece of legal work. The other is information that has been extracted from executed documents, meaning documents that have been signed.